A data engineer maintaining a Model Context Protocol (MCP) client library for an analytics team is unsure how to write non-text arguments into headers. His draft wraps numbers in quotes and turns yes/no switches into 1 and 0.

The value encoding cases in SEP-2243 (created 2026-02-04, Final) show the expected form. That proposal mirrors tool parameters marked with `x-mcp-header` into `Mcp-Param-{Name}` headers on the Streamable HTTP transport, and booleans, integers and floating-point numbers appear there as plain text:

```
true     ->  Mcp-Param-Flag: true
false    ->  Mcp-Param-Flag: false
42       ->  Mcp-Param-Count: 42
3.14159  ->  Mcp-Param-Value: 3.14159
```

He drops the quotes, writes booleans as `true` and `false`, and applies no Base64 to these values. SEP-2243 preserves the design as accepted, so changes made after finalization appear only in the current MCP specification.